The effort level is the dependable control for reducing how much Claude Sonnet 5.5 thinks, and a system prompt request to think less is not. Turning effort down has side effects in agentic work. At `low`, the model keeps its thinking short and can skip verifying a change it made. At both `low` and `medium`, on long agentic tasks, it is more likely to stop and check in with the user before the work is complete.